Step 3 of `/review-commerce-agent`, a command in the commerce-builder plugin (anthropics/commerce-agents), produces the conversion table. It has one line for each row of the agent map made in Step 1, and a row that already matches the reference says so. The rows are ordered deliberately. Evals comes first when it applies, since it measures the rest. Request comes early, because it is config and assembly code and its effect shows in the next turn's usage. Loop, the largest row, comes last. After presenting the table, the command stops and asks which rows to convert.